**Sparing Claude Desktop users the Connect button for remote MCP servers**

New hires at Kwame's insurance brokerage kept opening tickets that said Claude could not see the company's remote tool server. Each time, the person had simply never pressed Connect, so he had started walking every starter through it.

Administrators list such servers in `managedMcpServers`, the Claude Desktop managed configuration key for MCP servers. Claude Desktop v20.10192.0 (2026-12-29) gave remote entries two options so that users don't have to press Connect:

- `oauth.autoConnect`, for Windows.
- `oauth.enterpriseManaged`, which uses the organization's identity provider.

Kwame's staff are on Windows, so `oauth.autoConnect` is open to him, and `oauth.enterpriseManaged` is the route through his identity provider. Both options were added for remote entries. One warning applies before he rolls the change out: an entry that lacks what these options need isn't loaded.